Step 4 of the Claude Code Migration Kit is the compile step, run by `prompts/05-survey-build.md` with the bans defined in `templates/settings.json`. A single survey build, meaning one compiler run across all the translated code, grades everything. The resulting error list becomes a machine queue sliced by module. Fixer agents then work through that queue without access to the compiler.